**Q: Someone on my team keeps mentioning "the 4Ds" when we talk about working with AI. What are they?**

They mean the 4D Framework for AI Fluency, which is taught in Claude Academy's AI Fluency for Builders course. It has four competencies, each starting with D: Delegation, Description, Discernment, and Diligence.

Delegation is deciding which work AI handles and which stays with you. Description is communicating clearly what you need and how AI should approach it. Discernment is evaluating what comes back before you act on it. Diligence is owning the final result fully, whatever part AI played. The course shows how each of the four shapes your collaboration with AI and how each applies to your daily work.